# Choosing a memory tool handler by SDK language

Claude's memory tool stores files across conversations, but the application has to execute every operation that Claude requests. How much of that handler a developer writes depends on the SDK language and on where the data should live.

| SDK | What to use |
|---|---|
| Python | Subclass `BetaAbstractMemoryTool`, or use `BetaLocalFilesystemMemoryTool` |
| TypeScript | Use `betaMemoryTool`, or `BetaLocalFilesystemMemoryTool` |
| C# | Subclass `BetaAbstractMemoryTool` |
| Java | Implement `BetaMemoryToolHandler` |
| PHP | Wrap a handler closure in the generic `BetaRunnableTool` |
| Go, Ruby | No memory helper; run the tool-use loop yourself |

**If local files are enough** and the project is in Python or TypeScript, choose `BetaLocalFilesystemMemoryTool`. It is a finished implementation that keeps memory on the local filesystem.

**If memory belongs in your own storage**, such as a database, cloud storage, encrypted files or files on disk, use the helper for Python, C#, TypeScript or Java. Each of those four helpers manages the tool interface and the loop, which leaves the storage logic to you.

**If the project is in Go, Ruby or PHP**, plan for more of your own code. The examples for these three languages keep memory in an in-memory store built for demonstration, and those stores do no path validation. Before production, replace the store with real storage and add validation that rejects paths outside `/memories`.

The word "Beta" in these names reflects where the helpers and the tool runner live, which is the SDK's beta namespace. The memory tool on its own needs no beta header.